Who do you ask once the on-screen suggestions run out? A developer of a museum audio-guide app faced that question. His Google Cloud project wouldn't link in Anthropic's Verification Portal, he had worked through the likely causes that the portal listed under its message, and his remaining plan was to post in a public forum and hope.

Anthropic offers two contacts for more help with linking a cloud account: the organization's Anthropic account team, or Anthropic support at https://support.claude.com/en/articles/9015913-how-to-get-support. Those contacts cover each kind of account that the Verification Portal links, whether an AWS account, a Google Cloud project, or an Azure subscription.

Whichever he chooses, the museum developer should include his organization's name, the account's ID, and the exact message that the portal showed.